A field officer at Prosper Global takes down a report in a local language and is curious about what happens to such a message in the organization's AI trial. In the test flow for CARM, the Community Accountability Reporting Mechanism, the steps run in a fixed order. First, direct identifiers and the most sensitive content are screened and redacted. Claude then translates the report into clear English, tags it by theme, and proposes a severity grade against the team's six-level grading matrix, adding a short rationale. A CARM staff member reviews that output against the original and confirms or adjusts the grade. The work runs through the Claude Enterprise interface, with the grading guidance loaded as shared project knowledge. At the time of the Claude case study, this was testing, not production.